**I assumed `--workspace-id` gets dropped once the `ant` CLI is pointed at Amazon Bedrock. Right?**

It isn't dropped. When `ant`, the Claude Platform CLI, uses Amazon Bedrock, the value of `--workspace-id` still goes out as the `anthropic-workspace-id` header. The environment variable `ANTHROPIC_WORKSPACE_ID` is the equivalent of the flag:

```sh
export ANTHROPIC_BEDROCK_REGION=us-east-1
export ANTHROPIC_WORKSPACE_ID=wrkspc_...
ant beta:bedrock:agents list
```

The mix-up is understandable, because some other general settings are ignored on Bedrock: `ANTHROPIC_CUSTOM_HEADERS` is not applied, and `--base-url` and `ANTHROPIC_BASE_URL` are not used. Keep this variable separate from `ANTHROPIC_AWS_WORKSPACE_ID`, which selects Claude Platform on AWS and takes precedence over Bedrock settings.